**A handover conversation about Claude's history-editing check**

Priya was taking over an agent service that trims old messages before each Claude request, and Tomás walked her through the risk.

"Claude checks whether a thinking block you send back still matches the conversation that produced it," he said. "Our trimming breaks that match, and the result can be a 400 saying the block is bound to a different conversation."

"On every model?"

"Four of them enforce it on every account: Claude Fable 5.2, Claude Mythos 5.2, Claude Opus 5.6 and Claude Sonnet 5.6. Claude Mythos 5.1 does too, on the Claude API, Vertex and Foundry. For Mythos 5.1 on other platforms, and for Claude Fable 5.1 and Claude Opus 5.5, you're sure to get it only with `prefix_mismatch_behavior` set to `"error"`. Unset, it's possible."

"Our Bedrock account is old. Does that help?"

"Don't count on it. On Amazon Bedrock and Vertex, that possible 400 applies to accounts and projects that first used Claude there on or after August 31, 2026. Ones that started earlier might get it or might not. An old account has the same repair work as a new one."

Priya asked whether backing off and resending would do.

"An identical body fails each time. Strip thinking blocks and retry once, or resend with `thinking.block_binding.prefix_mismatch_behavior` set to `"drop_block"`. The second option needs the beta `thinking-binding-controls-2026-08-01`. The Claude API, Claude Platform on AWS, Bedrock and Vertex have it, but Foundry is unconfirmed."

"And after that?"

"We change the service so it stops rewriting history."